A Claude API user profile may show an open ban for which your webhook endpoint never received anything. That is expected when the action opened before the endpoint was registered or before Anthropic turned on event delivery for your organization, and such an action remains visible on the profile. The event in question, which signals a newly opened restriction or ban in the organization webhooks beta, is `user_profile.enforcement_action_opened`. Its delivery isn't live, so Anthropic isn't sending it.